Noor, a freelance consultant, runs a Claude Managed Agents session for a client and wants two numbers for her project notes: what the session has cost so far, and how much tool work the server carried out along the way.

Both appear in the beta API's session usage snapshot, `BetaManagedAgentsSessionUsageSnapshot`, which captures a session's cumulative usage at a point in time. The `list_cost` field, of type `BetaMonetaryAmount`, is the cumulative list cost of the session across all turns, priced at public list rates. The `server_tool_use` field, of type `BetaManagedAgentsServerToolUsage`, is the cumulative server-executed tool usage across all turns.

Each covers every turn, so Noor does not need to add up turns herself. She labels the cost in her notes as a public list-rate figure, and she allows for either field being absent, since both are optional.